A design team lead at a furniture retailer wants to turn a layout into something clickable, then bring the result back next to other variations and keep editing. She is curious whether newer models made that loop any better.

Figma CEO Dylan Field said they did, in Anthropic's case study on Figma. He called Claude Sonnet 4.5 "a very impressive model," citing how much it can plan ahead and how much it can reason about complex codebases. He highlighted the improved round-trip workflow between Figma Design and Figma Make: copying designs in, generating working prototypes, then bringing them into the design canvas to iterate further and compare explorations side by side. "We had no idea how much better this round trip would get with Sonnet 4.5... it's been a very happy surprise," Field said.